**Q: If a Claude beta has an identical name everywhere, can I assume that a beta I tested on the Claude API also works on any cloud platform that offers Claude?**

The first half is correct, but the conclusion doesn't follow. A beta name is the string that switches on an experimental Claude feature, such as `context-management-2025-06-27` for context editing. That string stays the same on every platform that accepts the beta, so you need no per-platform translation table for names. Acceptance is a separate matter: not every platform accepts every beta. A beta that works on the Claude API may therefore be one that your target platform doesn't take, so confirm support for that specific beta before you depend on it there.